**Grading RAG answers with a reason and a verdict**

Deciding whether a pipeline's final answer is right can be handed to a second model that sees both the Generated Answer and a known Correct Answer. The grader writes its reasoning first and then a `true` or `false` verdict, each inside its own XML tag:

```xml
<content>
<explanation>...</explanation>
<is_correct>false</is_correct>
</content>
```

Anthropic's Claude Cookbook guide on retrieval augmented generation, published July 2, 2024, grades answers this way. In its recorded run, Claude 3 Haiku wrote the answers and Claude 3.5 Sonnet acted as judge. The guide calls this step the end-to-end evaluation.